**Q: "Required by law" and "exigent risk of serious harm" sound abstract. What concretely could lead Anthropic to preserve records outside our customer-managed key?**

Anthropic gives examples for both. With customer-managed encryption keys (CMEK), a case of legally required retention is material reported to NCMEC under 18 U.S.C. § 2258A. For exigent risk of serious harm, the examples are CBRNE weapons development, offensive cyberattacks, and imminent threats of violence. In these cases Anthropic may preserve specific records under Anthropic-managed encryption instead of your key. A third case sits alongside those two: violations of Section D.4 of Anthropic's Commercial Terms of Service, or equivalent terms in a customer's other applicable agreement with Anthropic.